An administrator at an eligible Claude Enterprise organization who wants to read a project tag key's values through List Project Tag Values, a beta endpoint of the Claude Admin API, needs a credential that meets two conditions. It must be an Admin API key at the organization level, and it must have the right scope. The scope that this endpoint accepts is `read:project_tags`.